**Where does an MCP group charter file go?**

It goes in the `modelcontextprotocol/modelcontextprotocol` repository on GitHub, and the folder depends on which kind of Model Context Protocol (MCP) group you are chartering:

```
docs/community/working-groups/<name>.mdx    # working group
docs/community/interest-groups/<name>.mdx   # interest group
```

Replace `<name>` with your group's name. Both kinds of charter are `.mdx` files, and both start as a copy of `.github/CHARTER_TEMPLATE.mdx` from that same repository. Putting the file in the right folder is only part of the submission, since the pull request also needs a navigation entry in `docs/docs.json` and a line under "Current groups".